Odile has packed a revised plugin into a `.zip` and wants to publish it to her company from a terminal. The Plugins API's Create Plugin Version endpoint does this:

```bash
curl https://api.anthropic.com/v1/organizations/plugins/$PLUGIN_ID/versions \
    -H 'Content-Type: multipart/form-data' \
    -H 'anthropic-version: 2026-10-21' \
    -H "Authorization: Bearer $ANTHROPIC_API_KEY" \
    -F 'files[]=@/path/to/file'
```

The key must be an Admin API key with the `write:plugins` scope. Each part is named `files[]`; a part named plain `files` is not read. The upload must include the manifest, `.claude-plugin/plugin.json`, and its `name` must equal the Plugin's `name`. Only Plugins in a `manual` marketplace accept uploads, while repository-synchronized ones get versions from the repository. The new version is served to members unless the served version is pinned.

This API is for Claude Enterprise organizations only, excluding Claude Platform (Claude Console) organizations and any with HIPAA readiness enabled.